**How do I turn off MCP background jobs in Code sessions?**

Set `CLAUDE_CODE_DISABLE_MCP_TASKS` to `1` under `env` in Claude Code managed settings. That stops the jobs that Claude Desktop on 3P 19.28495.1 or later allows in Code sessions, where a remote MCP server's tool runs in the background while Claude ends its turn and resumes by itself when the job is done.

Take care when creating those settings. New Claude Code managed settings can replace Claude Desktop's policy, the sandbox included. Use Anthropic's procedure "Add a key to Claude Code managed settings" to add the variable.